Ingrid's team mixes Windows machines with others, and she wrote a shared Claude Code skill whose startup commands use PowerShell syntax. On a colleague's computer they were handed to bash.

These are injected commands, the `` !`<command>` `` placeholders that run before Claude sees a skill. Claude Code chooses the tool for them from the frontmatter `shell` key and the environment:

- `shell: powershell` with the PowerShell tool enabled runs them through the PowerShell tool.
- `shell: bash` where bash isn't available fails the invocation before anything runs.
- Every other combination uses the Bash tool when bash is available, and the PowerShell tool when it isn't.

Ingrid should declare the shell:

```yaml
---
name: env-report
description: Report on the local environment
shell: powershell
---
```

Each colleague also needs the PowerShell tool enabled. Without it, a machine that has bash still sends the commands to the Bash tool.